**`project_write` and `project_delete` results**

`project_write` and `project_delete` are two methods of the `Projects` tool in the TypeScript Agent SDK. A `project_write` result always includes `path`, `doc_uuid` and the boolean `replaced`, and it may add `present_to_user` and `local_path`. A `project_delete` result is shorter, with `path` and the boolean `deleted`. Either one can also carry an optional `notice`.

```typescript
| {
    method: "project_write";
    notice?: string;
    path: string;
    doc_uuid: string;
    replaced: boolean;
    present_to_user?: boolean;
    local_path?: string;
  }
| {
    method: "project_delete";
    notice?: string;
    path: string;
    deleted: boolean;
  }
```